**Q: New to this. Where do loose details like URLs, dates and background notes go when Claude summarizes a long chat?**

In the summary format from the Claude Cookbook recipe "Session memory compaction," they go under Key References, the last of six headings in the session memory (the structured summary that lets a conversation continue after older messages are replaced). It holds important details needed to continue, in four groups:

- **Identifiers:** IDs, paths, URLs, names, keys
- **Values:** numbers, dates, configurations, credentials (redacted)
- **Context:** relevant background information, constraints, preferences
- **Citations:** sources referenced during the conversation

Note the condition on credentials: the prompt lists them among the values to keep, but in redacted form.